**Troubleshooting: the Compliance API rejects an ID with a 400**

**Applies to:** Claude Platform's Compliance API, for responses with status 400 and type `invalid_request_error` that complain about a file or project ID.

**Symptom:** `Invalid claude_file_id format: 'claude_gen_file_01TbR8wAcCeFhJkLnPqStUvX'`

A file endpoint (`/v1/compliance/apps/chats/files/*`) received a `claude_gen_file_...` ID, a form that it refuses. These endpoints handle IDs from a chat message's `files` array, project file IDs (the `claude_proj_file_...` form among them) and the `claude_file_...` entries of `generated_files`. Send the content or metadata request to the generated-file endpoints.

**Symptom:** `Invalid claude_gen_file_id format: 'claude_chat_01H5CWunD7RpVJ5bHa8RCkja'`

A generated-file endpoint (`/v1/compliance/apps/chats/generated-files/*`) was given an ID in a form it does not accept. Any entry of a message's `generated_files` array works there, whether it starts with `claude_file_` or `claude_gen_file_`, so check that the path value really came from that array.

**Symptom:** Either message appears although the endpoint is correct.

Truncation or alteration has damaged the ID. Return to the response that supplied it and take a fresh copy.

**Symptom:** `project_ids[] holds a value that is not a valid project id.`

The list of cloud sessions, `GET /v1/compliance/apps/sessions/remote`, could not apply its project filter because a value is malformed. Correct that value. A different message, starting `project_ids[] does not take this kind of project yet.`, points to a classic project, which the filter does not support. In that case, list without the filter and compare each session's `claude_project_id`, bearing in mind that the unfiltered list leaves out some sessions.